**Q: It's my company's own bank account, so surely the small-business plugin will put our full account and routing numbers in a report. The restriction is just for other people's accounts, isn't it?**

That belief is mistaken. Anthropic's small-business plugin, in the anthropics/knowledge-work-plugins repository, covers both cases in its shared file `small-business/shared/personal-data.md`. Full bank account and routing numbers are never reproduced in any output, "for the business or for anyone it pays." The most an output may show is the last four digits or the bank name. A report can identify the company's account, or the account of someone it pays, in one of those two ways, but it does not print the complete account or routing number.